A product manager asks Claude what is blocking the next release and gets back general advice about release planning. She has taken to copying ticket text into the channel by hand so the answers say something useful.

When Claude Tag's replies feel thin or generic, the likely cause is that Claude lacks access to the tools the work lives in. The fix is to ask whoever manages Claude Tag for the channel to connect those tools to that channel. Only admins and channel managers can add connections, so a regular member makes the request and doesn't add them directly.

There is also a personal option: her own connectors can cover her own requests, where this is available to her organization. For the channel as a whole, she names the tracker her team uses and asks for it to be connected.